The solstone connector for Claude, which lets Claude work from a user's solstone personal journal, provides 13 tools. In alphabetical order they are `fetch`, `get_activity_sources`, `get_entity`, `get_transcript`, `get_week`, `list_activities`, `list_entities`, `list_facets`, `list_transcripts`, `recall_memory`, `save_memory`, `search` and `suggest_correction`. The tools appear on the connector's Claude marketplace listing at claude.com/marketplace/plugins/solstone.